**Right now I bounce between my documents, my email and a separate chat window all day. Is there a way to have Claude help with whatever I've got open in Microsoft 365, without all the switching?**

Yes, the Claude for M365 add-ins do that. They are Claude-powered add-ins that sit inside Excel, PowerPoint, Word, and Outlook. You can chat with Claude about the file or email that is open in front of you, and you can ask it to read the content or to edit it. You can also move work among those four apps without leaving the app you are in.